**Q: My understanding is that Anthropic's doc-coauthoring skill only looks at the whole document after every section is finished. Correct?**

No, the first full read comes earlier. The doc-coauthoring skill in the anthropics/skills repository tells Claude to re-read the entire document as it nears completion, defined as 80% or more of the sections done. Claude announces the re-read, goes through the full text and gives feedback on four things: flow and consistency across sections, redundancy or contradictions, anything that feels like "slop" or generic filler, and whether every sentence carries weight. A separate review of the complete document follows later, when all sections have been drafted and refined.